**Do we need to write all our own HR skills for Claude from scratch? And if there's a ready-made set, are we stuck with its process?**

The answer to both is no. Claude's Human Resources plugin adds a set of HR skills at once, where a skill is a saved set of instructions for one task. The plugin covers recruiting, onboarding, performance reviews, compensation analysis, and policy guidance.

After you add it, you can use its skills in any chat by typing `/` and the skill's name, for example `/policy-lookup` or `/onboarding`. You can also customize the plugin so that its skills follow your team's own process.